**Checkpoint TTL? A minute or so seems harmless.**

Use none. In the Access Transparency transparency log (beta, read through the Compliance API), a checkpoint is the signed statement of the log's size and root hash, and a new one is published whenever the log grows. A cached copy hides the current size, so Access Transparency events that were served recently look as though the log does not cover them. The endpoint sends `Cache-Control: private, no-store`. Request it again whenever you need the latest state:

```bash
curl --fail-with-body -sS \
  "https://api.anthropic.com/v1/compliance/transparency_log/checkpoint" \
  -H "x-api-key: $ANTHROPIC_COMPLIANCE_ACCESS_KEY" \
  -H "anthropic-version: 2026-10-21"
```

Saving the last checkpoint you verified is a separate matter. That copy is your baseline for a consistency proof, and it never stands in for the latest one.